Field crews at a drone-survey company can halt a report-writing agent midway from their phones. The Go backend did this with a one-line helper from the Claude SDK, and in Go SDK v2 (Claude API version 2026-10-21) the helper has vanished.

It belonged to a group of four beta union constructors whose sole argument was `type_`. That value is now a constant, the functions had nothing left to accept, and they were deleted:

- `BetaManagedAgentsEventParamsOfUserInterrupt`
- `BetaManagedAgentsMultiagentRosterEntryParamsOfBetaManagedAgentsMultiagentSelfs`
- `BetaManagedAgentsCredentialNetworkingParamsOfUnrestricted`
- `BetaOutputBehaviorParamOfCreateNew`

Build the union yourself and set the field for the variant to a pointer to the empty struct. For the Claude Managed Agents interrupt event:

```go
anthropic.BetaManagedAgentsEventParamsUnion{
	OfUserInterrupt: &anthropic.BetaManagedAgentsUserInterruptEventParams{},
}
```

The struct's `Type` marshals as its one value when left out. The other three deleted constructors are replaced in the same way.